The WebSockets troubleshooting guide, titled "Common Issues", belongs to the Zoom plugin for Claude, a partner-built plugin in Anthropic's knowledge-work-plugins GitHub repository. It offers quick diagnostics for Zoom WebSockets event subscriptions and covers three problems. The first is not being able to find the WebSocket URL. The second is disconnects and reconnect loops, and the third is a connection that receives no events. The file is located at `partner-built/zoom-plugin/skills/websockets/troubleshooting/common-issues.md`.